A non-default workspace adds two tasks to a programmatic-access install of Anthropic's MCP tunnel Helm chart (Claude Platform, research preview). First, add the federation rule's service account to the workspace that holds the tunnel, since the Tunnels API authorizes against that account's workspace memberships. Second, put the workspace ID in `values.yaml`:

```yaml
api:
  wif:
    federationRuleId: "fdrl_..."
    organizationId: "00000000-0000-0000-0000-000000000000"
    workspaceId: "wrkspc_..."
```